**What's the class I instantiate in Python for Claude Platform on AWS, and is it considered stable yet?**

Use `AnthropicAWS`, which comes with the `anthropic[aws]` package:

```python
from anthropic import AnthropicAWS

client = AnthropicAWS()
```

As for stability, the SDK client for Claude Platform on AWS is a platform-specific client and it is in beta.

For anyone migrating from Amazon Bedrock, it stands in for whichever client you had before. Code written for Claude in Amazon Bedrock (`bedrock-mantle`, the Messages API endpoint) used `AnthropicBedrockMantle`. Code written for `bedrock-runtime` (the InvokeModel and Converse APIs) used `AnthropicBedrock`, or went through the Bedrock or AWS SDK. On Claude Platform on AWS, all of those give way to the platform-specific client.